Users can see the same passage twice in a streamed reply when auto-resume (`betaAutoResumeMiddleware` in the Anthropic TypeScript SDK) is active and a fallback model takes over, because that model restarts the text and does not continue it. The fix belongs in the display: wipe what the reply has shown since the last tool result, and leave the history you send back as it is. The signal to do so is the arrival of the `fallback` block. A `text` listener never receives that block, so add a `contentBlock` listener alongside it.